`member_usage_ring_enabled` is an update type in the Claude Compliance API. It appears in the `updates` array of a `ClaudeOrganizationSettingsUpdated` activity, listed by `GET /v1/compliance/activities`, and records a change to the setting that shows members a usage ring in the message box. Its `current_value` and `previous_value` are each a boolean or null. A null `previous_value` means the organization had never set the option, which reads as off. This entry therefore shows a move from off to on:

```json
{
  "type": "member_usage_ring_enabled",
  "current_value": true,
  "previous_value": null
}
```